Vincent is Clio's legal AI agent, and the Clio plugin for Claude lets users hand it their harder legal questions. The agent plans its own research, reads the sources and comes back with a cited answer. While it works, Claude shows the progress. Before Vincent takes any step that needs the user's approval, Claude asks the user.